**Q: I need to see who has access to a particular Claude project. Is there an API call for that, or do I have to piece it together myself?**

There is a single call for it. The Claude Compliance API has a "List project collaborators" endpoint:

```
GET /v1/compliance/apps/projects/{project_id}/collaborators
```

It lists the users, groups and organization-wide grants on the project you name in the path. Each entry in the response represents one active role assignment on that project, so you see both who or what was granted access and which role they hold. Because grants to groups and to the whole organization appear next to grants to individual users, expect entries of several kinds in the same list, and check each entry's `type` to tell them apart.